**Limits on `budget_tokens` for older Claude models**

*I maintain a TypeScript app on an older Claude model that uses thinking budgets. What range is valid for the budget?*

Two limits apply. On older models, extended thinking in the Claude API is enabled with `thinking: {type: "enabled", budget_tokens: N}`. N has a minimum of 1024, and it must be strictly less than `max_tokens`. These request fields satisfy both conditions:

```typescript
max_tokens: 16000,
thinking: { type: "enabled", budget_tokens: 1024 },
```

A budget of 16000 would break the rule here, since it equals `max_tokens`. Keep this form for older models only: `budget_tokens` is deprecated on Opus 4.6 and Sonnet 4.6, and returns a 400 on Fable / Mythos 5/5.1/5.2, Opus 4.7+, Sonnet 5+ and Claude Haiku 5.5.